**Q: Admin here. Where did the Routines toggle for Claude Code on the web go?**

It moved in Claude Code 2.1.280. The admin on/off setting for Routines in Claude Code on the web was relocated to this path:

Admin settings → Capabilities → Remote sessions

If you start from the Claude Code admin page, you can still get there without working through the menus, because the same release gave that page a link to the setting. The on/off control itself lives under Remote sessions.